An airline catering company deploys one cluster from Git with Argo CD and another with Kustomize manifests. Its engineer must take down a compromised Claude Enterprise MCP tunnel in both, but finds commands written only for Helm and Docker Compose.

Installs managed with Argo CD or `kubectl apply` (Kustomize included) follow the Helm instructions wherever their tool has none of its own. When stopping the stack, both leave out the `helm uninstall` line, and Argo CD needs automated sync turned off first. After the Owner archives the tunnel, and not before, the engineer runs:

```bash
kubectl delete deployment,replicaset -n mcp-tunnel -l app.kubernetes.io/instance=mcp-tunnel --cascade=orphan
kubectl delete pod -n mcp-tunnel --grace-period=1 \
  -l app.kubernetes.io/instance=mcp-tunnel,app.kubernetes.io/component=gateway
kubectl -n mcp-tunnel get pods
```

These commands cut open calls. With Argo CD, finished pods of the `mcp-tunnel-cert-renew` CronJob can stay in the final listing.